**Can someone explain in plain terms what decides how much more traffic I can send a Claude model from one minute to the next?**

That is the Claude API's ramp limit, and it works from your own history. Take your organization's highest per-minute usage of the model in the recent past and add an increment called the step. The sum is your ramp limit. Each minute you can go as far as one step above that peak, and usage that succeeds at the higher level raises the limit further. The climb ends at your organization's rate limit, where the ramp limit stops rising. Input and output tokens are counted separately, and the step varies by model and can change.